**What's the format for the header of a Claude Agent Skill? An example would help.**

The header is YAML frontmatter, a block of metadata placed between two `---` lines, and it carries a `name` field and a `description` field. Here it is for a Skill that processes PDFs:

```yaml
---
name: pdf-processing
description: Extract text and tables from PDF files, fill forms, merge documents. Use when working with PDF files or when the user mentions PDFs, forms, or document extraction.
---
```

These two fields provide the Skill's discovery information, which Claude loads at startup. In this example the name is `pdf-processing`, and the description says what the Skill does before saying when to use it.